An engineer debugging a patent scouting agent on `claude-opus-5-6` sees several searches in one reply, mixed with output from small programs Claude ran. She cannot tell which program triggered which search, and has been guessing from their position.

That pattern comes from dynamic filtering in the web search tool: Claude writes and runs code that trims search results before they reach the context window. It needs `web_search_20260209` or a later version, and Claude 4.6 or later models or Claude Mythos Preview. Microsoft Foundry and Claude Models on Google Cloud (Google managed) offer only basic `web_search_20250305`, without it.

When a search takes this route, the Messages API response also holds the code execution tool's result blocks. Every nested `server_tool_use` and `web_search_tool_result` pair has a `caller` field that identifies the code execution call behind it. Grouping pairs by `caller` gives her the exact mapping.